**Cutting off internal networks and files from web automation**

A page on the open web can contain text meant to manipulate Claude, so the machine that loads it should expose very little. That means a container or virtual machine reserved for the job, running with minimal privileges, unable to see sensitive filesystems or internal networks, and blocked from private, link-local, and loopback ranges unless the task requires them. Companion tools get isolated in the same manner. This environment is where the browser and the executor (the code running Claude's calls) belong when you deploy the browser use tool, `browser_toolset_20260801`.